The structured outputs feature of Claude Platform is the option to use when Claude must return JSON that follows a schema. For that job it takes precedence over prompting techniques for consistency, such as describing the format in the prompt or supplying example outputs. One exception applies: a developer who needs more flexibility than a schema allows should use the prompting techniques instead.